`/new-sdk-app`, from Anthropic's agent-sdk-dev plugin, tells Claude not to consider the setup of a Claude Agent SDK application complete until the code verifies successfully. In a TypeScript project, that means running the check below, fixing all type errors, and proceeding only when type checking passes with no errors:

```bash
npx tsc --noEmit
```

In a Python project, verification consists of confirming that imports are correct and checking for basic syntax errors.